# On-call runbook: Claude API requests rejected after a model switch

Fetch the new model's entry from the Models API, open its `capabilities` object, and match the failing request to a row.

| Request contains | Purpose | Flag to read | When `false` |
| :-- | :-- | :-- | :-- |
| `thinking: {type: "disabled"}` | Turns thinking off | `thinking.types.disabled.supported` | 400 error |
| `thinking: {type: "between_tools"}` | Turns off up-front thinking | `thinking.types.between_tools.supported` | 400 error |
| `wait_20261101` tool, or `tool_result` with `status: "running"` | Async tools: reply to a slow call now, send the result later | `async_tools.supported` | 400 error |

**Step 1: the flag is `false`.** Remove the setting or choose another model. On Claude Sonnet 5.5, `"disabled"` is rejected but the `between_tools` flag is `true`. Models without thinking support show `true` for `disabled`.

**Step 2: the flag is `true`.** Look for a second cause.

- Thinking: the request's effort level may be one the model doesn't allow with thinking off, or with `"between_tools"`.
- Async tools: the call may be one that can't be async, or the organization may have HIPAA readiness enabled.

**Step 3: web search or code execution is involved.** Read `server_tools.web_search.supported` or `server_tools.code_execution.supported`. A `true` value confirms that at least one version of the tool is accepted, which may not be the version in the request. Then ask whether organization settings changed, since an administrator can disable web search even for a model that supports it.